**`CompleteResult` (MCP schema 2026-07-28)**

`CompleteResult` is what a Model Context Protocol (MCP) server returns for a `completion/complete` request, the request a client sends to ask for completion options. Two members are required: the `resultType` string and the `completion` object. The `_meta` member, of type `ResultMetaObject`, is optional, and the index signature permits additional keys.

```ts
interface CompleteResult {
  _meta?: ResultMetaObject;
  resultType: string;
  completion: { values: string[]; total?: number; hasMore?: boolean };
  [key: string]: unknown;
}
```